**A text-only filter belongs in the display code, not the history**

Suppose an agent loop for Claude Opus 5.6 has a helper that discards blocks with no content before saving the assistant turn. By default the `thinking` blocks from Claude Opus 5.6 are empty, so the helper removes them from the message that later goes back with the tool results. The Messages API returns a 400 error for thinking blocks that were partly dropped, edited or reordered. Keep the received assistant message whole, empty blocks included, and echo it unchanged.